A physician at a trial site treated a participant quickly for an alarming reaction, and the person was never admitted or close to death. She asks whether it can still rank among the gravest events.

It can. The NIH/FDA protocol template in the clinical-trial-protocol skill, in Anthropic's anthropics/healthcare GitHub repository, gives an example definition of a serious adverse event (SAE) drawn from 21 CFR 312.32(a). Under it, important medical events that may not result in death, be life-threatening or require hospitalization may be considered serious. The test rests on appropriate medical judgment and has two parts: the event may jeopardize the participant, and it may require medical or surgical intervention to prevent one of the definition's listed outcomes, such as death, inpatient hospitalization, or persistent or significant incapacity. The physician applies her judgment to both parts before classifying the reaction.